**How can I see requests for a higher spend limit in my organization, either all of them or just one, using the Anthropic TypeScript SDK?**

These are called spend limit increase requests, and they are under `client.organization.spendLimits.increaseRequests`.

```ts
const page = await client.organization.spendLimits.increaseRequests.list({ ...params });
const one = await client.organization.spendLimits.increaseRequests.retrieve(spendLimitIncreaseRequestID);
```

To list them, `list` takes a params object, sends GET /v1/organizations/spend_limit_increase_requests and returns a `SpendLimitIncreaseRequestsPageCursor`. To fetch one, `retrieve` takes only the request's ID, sends GET /v1/organizations/spend_limit_increase_requests/{spend_limit_increase_request_id} and returns a `SpendLimitIncreaseRequest`. The URL segment is `spend_limit_increase_requests`, directly under /v1/organizations, even though the SDK nests the resource inside `spendLimits`.